Several articles in a gardening newsletter's archive came back without summaries after a bulk job with Claude, and the developer's log shows nothing about what went wrong. The Message Batches API reports an outcome per request, and the Anthropic C# SDK exposes the kind of error for those that failed. While iterating `client.Messages.Batches.ResultsStreaming`, she calls `item.Result.TryPickErrored(out var failed)`. When that returns true, the error type is read from `failed.Error.Error.Type.Raw()`. The path has `Error` twice, followed by `Type` and a call to `Raw()`.

```csharp
// client is an AnthropicClient; batch has ended
await foreach (var item in client.Messages.Batches.ResultsStreaming(batch.ID))
{
    if (item.Result.TryPickErrored(out var failed))
    {
        Console.WriteLine($"{item.CustomID}: {failed.Error.Error.Type.Raw()}");
    }
}
```

Printing `item.CustomID`, the label set on each request at submission, ties every error type in the log to its article.